**`CLAUDE_CODE_SHOW_HIDDEN_CHARACTERS`**

`CLAUDE_CODE_SHOW_HIDDEN_CHARACTERS` controls whether Claude Code reveals invisible characters in Claude's replies and in command output. With the value `1`, such characters are displayed as codes like `<U+200B>`. With the value `0`, they are left invisible. The variable requires Claude Code v2.1.326 or later.

```bash
export CLAUDE_CODE_SHOW_HIDDEN_CHARACTERS="1"
claude
```